A vending-machine operator's restocking assistant has a helper paused on two tool calls that would place snack orders. The route manager wants to call both off. Will the helper generate a reply first, and what will the app see?

In Claude Managed Agents (beta), that helper is a subagent whose session thread is blocked on `requires_action`. Sending `user.interrupt` with the thread's `session_thread_id` ends the wait without sampling the model. Each pending tool call is closed with an error tool result that reads "Tool execution was interrupted before completion. Please retry." The thread then emits `session.thread_status_idle` again, this time with `stop_reason: end_turn`.

The app can take that event as its cue to clear both order prompts. The interrupted subagent sends no end-of-turn report to the primary thread's agent. An interrupt also shouldn't be relied on to close pending tool calls in a workflow run's thread.